**Is there a quick way to see for myself whether adding background changes what Claude says?**

Try the two-tab exercise from Claude Academy's AI Fluency for Scientists (beta) course. Open claude.ai in two browser tabs and ask the same question in both, adding more context in the second. The course's first-tab prompt is:

```
Search for credible sources that show how people have used AI to transform how they work.

Give me a table: what they did, what evidence there is that it worked, and a link.
```

In the second tab, send the same request with your role and research area in front, plus a line asking for peer-reviewed studies and reports from serious institutions. Once both have finished, place the tabs side by side and compare the answers.